Marco administers laptops for a game studio that runs Claude Desktop on 3P. He has no company MCP servers to distribute, yet he wants Code sessions to ignore the servers that staff add on their own. He considered listing a dummy managed server just to trigger the block.

No placeholder is needed. The `strictPluginOnlyCustomization` key does this directly when Marco sets it to the following value:

```json
["mcp"]
```

With that value, a Code session doesn't load MCP servers defined on Claude Code's side, meaning `~/.claude.json`, a project's `.mcp.json`, or `claude mcp add`. It works even if `managedMcpServers` lists no server.

Order matters. Marco should update every device to Claude Desktop 19.56994.0 or later before deploying the key, because on an earlier version it can turn off other settings.